Omar administers CI runners that execute a Claude Agent SDK agent. He notices that some jobs leave a transcript file in the config directory and others leave none, though all of them send transcripts to the same external database.

The difference comes from how each run began. The jobs use a session store, a `SessionStore` adapter that mirrors transcripts to an outside backend, in either the TypeScript or Python SDK. Two cases keep a local file: a brand-new session, and a resume for which the store holds nothing. In both, the transcript under the config directory survives the run, and the store gets a copy. The third case is a run resumed from the store. There the SDK deletes the local copy when the run ends, leaving the store with the sole durable version. For resumed jobs, Omar should look in the database, since the runner keeps nothing.